**`anthropic_beta_claude_tag_slack_workspace` on destroy: nothing is deleted**

`anthropic_beta_claude_tag_slack_workspace` manages the Claude Tag settings of a Slack workspace that is already set up. When Terraform destroys this resource, Claude Tag keeps both the workspace and its settings. The channel resource behaves differently: destroying `anthropic_beta_claude_tag_slack_channel` removes the channel from Claude Tag, which can't be undone. Both resources come from Anthropic's Terraform provider and call the Claude Tag API, a beta for Claude Enterprise organizations only.